**Read-only status and the settings behind it in Claude Tag**

Read-only status applies to a Claude Tag domain entry, meaning an allow or block rule in a Bundle, whenever the entry has a setting that the Claude Tag API can't set. Three examples are a condition, shown in `match.condition`; a priority of the entry's own; and an approval requirement. These are examples rather than a complete list, and a single such setting is enough. The entry then reports `read_only` as `true` and can't be updated or deleted through the API, which is a beta limited to Claude Enterprise organizations.